**Q: Why does the clinical-trial-protocol template in anthropics/healthcare put weight on the Overall Design description, and does it need to match anything else in the protocol?**

Section 4.1, Overall Design, of the NIH/FDA clinical protocol template in the clinical-trial-protocol skill gives its reason up front: the scientific integrity of the trial and the credibility of the data from it depend substantially on the trial design. The description does have to agree with two earlier parts of the document. The template says it should be consistent with the Protocol Synopsis (section 1.1) and the Protocol Schema (section 1.2). The template is a suggested format for NIH-funded Phase 2 and 3 trials conducted under an FDA Investigational New Drug or Investigational Device Exemption application.